**I generated a strict enum from the published error types for Claude Managed Agents dreams, and my parser throws on anything else. Good enough? Also, how do `timeout` and `internal_error` differ?**

Add a fallback branch. The published set of dream error types is explicitly non-exhaustive, so a dream can report an `error.type` your enum has never seen, and a parser that throws would break on it.

As for those two values: a dream, the research-preview job that curates a memory store from past sessions, runs as a pipeline with a runtime budget. `timeout` tells you the pipeline went over that budget. `internal_error` is reported for a pipeline failure that has no classification.